**Q: To support both Windows and macOS, I was going to list our server twice in Claude Desktop's `managedMcpServers`, same name, different command each. Sound okay?**

No, that takes down the whole list. The Claude Desktop v5.1231.0 (2026-11-10) release notes said to keep each server in one entry. Two entries sharing a name make all of `managedMcpServers` unreadable, so no managed server starts, including the ones that are configured correctly, and plugins' MCP tools are blocked too.

Use a single entry and put the per-system commands in its `platformOverrides`, under `win32` for Windows and `darwin` for macOS. Versions older than 5.1231.0 drop an entry with no `command` of its own, so update all devices first or give the entry its own `command`, which makes it run on every system.